A wholesaler has emailed Dmytro a new spreadsheet of plumbing fittings, with changed prices, new quantities and some items his Horoshop (Хорошоп) shop has never carried. Retyping it all would take his weekend.

The import-price-list skill in Store Manager for Horoshop by MakeBox, a plugin listed in the Claude marketplace, deals with this kind of file. Its listing says it compares a supplier price list, a spreadsheet or a pasted table with a Horoshop catalog, and updates prices, stock and new products after approval. Dmytro can provide the spreadsheet or paste the table into the chat, then write "update prices from this file", one of the phrases the skill is meant for. The updates to his catalog depend on his approval.